# Code review: Messages API settings for Claude Fable 5.2 in Python

A pull request points a Python service at Claude Fable 5.2 and keeps these values for building its Messages API requests:

```python
model = "claude-fable-5-2"
thinking = {"type": "enabled", "budget_tokens": 8000}
forced_choice = {"type": "tool", "name": "lookup_order"}  # sent as the tool choice
temperature = 0.2
prefill_text = "Order status:"  # sent as the start of the assistant message
```

**`thinking`:** This is manual extended thinking, where the caller sets a token budget, and Claude Fable 5.2 answers it with a 400 error. Changing it to `{"type": "disabled"}` gives the same error. Adaptive thinking, in which the model determines when and how much to think, is always on, just as on Claude Fable 5.1. To control how deeply the model thinks, use the effort parameter. All five effort levels work, and `high` is the default.

**`forced_choice`:** Naming a tool that the model must call returns a 400 error on Claude Fable 5.2, and so does `{"type": "any"}`. The supported choices are `{"type": "auto"}`, which is the default, and `{"type": "none"}`.

**`temperature`:** Please delete it. Requests to this model should leave out the sampling parameters `temperature`, `top_p`, and `top_k`.

**`prefill_text`:** Writing the opening of the assistant message yourself is called prefilling, and Claude Fable 5.2 rejects it with a 400 error. Put the instruction in the system prompt.

Suggested replacement:

```python
model = "claude-fable-5-2"
choice = {"type": "auto"}
system = "Begin each reply with 'Order status:'."
```

Every comment here applies equally if the model is `claude-mythos-5-2`, since Claude Mythos 5.2 requests follow the same rules.